A strict validator in a car-sharing company's data pipeline rejects some records about claude.ai project labels. The rule was written from samples of classic projects only, and the rejected IDs all begin with `chan_`.

Those records are valid. claude.ai has classic projects and projects in the new projects experience. For a project in the new projects experience, the `claude_project_id` field in a project tag endpoint response holds the project's `chan_` ID.

The developer should loosen the rule so that `claude_project_id` accepts `chan_` IDs. An organization can start seeing them after an upgrade, which archives a classic project and creates a project in the new projects experience with its own ID. The project tag endpoints are in beta, with the header `ce-project-tags-2026-10-09`.